**Handing an Okta JWT to an Anthropic SDK, by language**

To exchange an Okta JWT for a short-lived Claude API access token through Workload Identity Federation, the SDK must first receive that JWT as its identity token. The place to put it depends on the language:

| Language | Option |
|---|---|
| Rust | `.identity_token()` |
| PHP | `identityProvider` |
| C# | `IdentityTokenProvider` |
| Java | `IdentityTokenConfig` |
| Go | `option.WithFederationTokenProvider()` |
| TypeScript | `identityTokenProvider` |
| Python | `identity_token_provider` |